# Pairing Session: Making Claude Opus 5.6 Think Less on Simple Questions

Two developers were working on a Python script that sends short arithmetic questions to the Claude API.

**Maya:** These questions are simple. On Claude Opus 5 I sent `thinking={"type": "disabled"}`, but Claude Opus 5.6 gives me a 400.

**Tomas:** Claude Opus 5 allows that, provided effort is `high` or lower. Combine it with `xhigh` or `max` and you get a 400 there too. Opus 5.6 always thinks, like Claude Sonnet 5.6 and Claude Opus 5.5, so no effort level makes `disabled` valid.

**Maya:** Could I give it a small thinking budget instead?

**Tomas:** Those three models return a 400 for a budget as well. Depth is set through `output_config.effort`. The levels are `low`, `medium`, `high`, `xhigh` and `max`.

**Maya:** What am I getting if I leave it unset?

**Tomas:** `medium`, on all three. Opus 5 is the one that starts at `high`. Try `low`, and ask for summarized thinking so we can read it.

```python
import anthropic

client = anthropic.Anthropic()

response = client.messages.create(
    model="claude-opus-5-6",
    max_tokens=16000,
    thinking={"type": "adaptive", "display": "summarized"},
    output_config={"effort": "low"},
    messages=[{"role": "user", "content": "What is 27 * 453?"}],
)

for block in response.content:
    if block.type == "thinking":
        print(f"Thinking: {block.thinking}")
    elif block.type == "text":
        print(f"Response: {block.text}")
```

**Maya:** Why branch on `block.type`?

**Tomas:** The two kinds of block keep their content in different attributes. A `thinking` block has it in `block.thinking`, and a `text` block has it in `block.text`. For harder questions, change the one argument to `output_config={"effort": "high"}` and keep the loop as it is.